**Fields and timing in `race.jsonl` (Claude Cookbooks)**

`race.jsonl`, the final run of the Claude Cookbooks latency optimization notebook, has every field of `sweep.jsonl` and two more. `call_first_visible_secs` gives each model call's seconds to its first text or tool call, measured directly. `first_cache_read` gives the first call's cache read. Seconds in `race.jsonl` are timed by the client that ran the loop, from the start of each request to its last event, so the network is included.